Some administrators wait for an unused bucket's status to clear with time, but in the Enterprise Frontier Safeguards (EFS) beta it changes only through action: delete the storage destination, or assign the customer-owned Amazon S3 bucket to a workspace once more. Until then, leave the IAM roles, KMS key, lifecycle rules, versioning and the bucket itself as they are. If the delete can't be done, consult your Anthropic account team ahead of revoking Anthropic's access. The Claude Console labels this state **Draining**.